The session for a community theatre's rehearsal-scheduling agent has been created, and the Ruby developer now wants to tell it what to do. A first attempt called a method named `send`, which is not the name that the SDK uses. In Claude Managed Agents, user input travels as an event of type `user.message`, and the Ruby SDK method is `send_`, whose trailing underscore avoids shadowing `Kernel#send`.

```ruby
client.beta.sessions.events.send_(
  session.id,
  events: [{
    type: "user.message",
    content: [{type: "text", text: "Draft next week's rehearsal schedule"}]
  }]
)
```

The session's ID comes first. `events` is an array, and the message's `content` is another array holding a block with `type: "text"` and the `text` itself. To see the agent's response, the developer opens the event stream with `client.beta.sessions.events.stream_events(session.id)` before this call, because the stream delivers only events that occur after it opens.